**An older snippet of mine turns off path checks in `AgentToolContext` with `unrestricted_paths`. I plan to reuse it so the agent can read `/data`. Still the way to do it?**

That option is gone. In the SDK for self-hosted Claude Managed Agents sandboxes, `AgentToolContext` no longer accepts `unrestricted_paths`, and passing it raises. The replacement is to name the directories you want: add `/data` to `allowed_roots` (`allowedRoots` / `AllowedRoots` in the other SDK spellings). The file tools `read`, `write`, `edit`, `glob` and `grep` can then reach the working directory plus that list. If the agent should not modify `/data` through `write` or `edit`, put it under `read_only_roots` too. Neither list constrains `bash`.